**Users of my Java app can hit a Stop button while waiting for Claude. How do I make the in-flight request actually end, retries included?**

Make the call asynchronously with the Anthropic Java SDK, keep the future, and cancel it when the user presses Stop. On Java 9 or later, canceling a call's future also aborts the HTTP request behind it and stops any retries:

```java
AnthropicClientAsync client = AnthropicOkHttpClientAsync.fromEnv();

MessageCreateParams params = MessageCreateParams.builder()
    .maxTokens(1024L)
    .addUserMessage("Hello, Claude")
    .model(Model.CLAUDE_OPUS_5_6)
    .build();

CompletableFuture<Message> message = client.messages().create(params);

// When the user presses Stop
message.cancel(true);
```

Check your runtime version. The SDK supports Java 8, but the abort-on-cancel behavior is specified only for Java 9 and later.